**Nightly sync is inflating our costs**

*I've built plenty of pipelines, and my default is to merge new rows into the warehouse table. With the Claude Enterprise Analytics API cost report, re-pulling the last few days makes my stored total larger than the API's. What am I missing?*

Merging is the likely cause. In cost and usage reports grouped by `product`, some usage and cost from the most recent hours can first appear under `product: null`, meaning it isn't yet attributed to a known product. A later data refresh assigns it a product. A merge then leaves the old null-product amount in your table next to the newly attributed row, counting the same cost twice.

Whenever you request recent days again, replace your stored rows for those days with the fresh response.